While reviewing a pull request, a cloud architect sees a single IAM role in the definition of a Claude agent on Amazon Bedrock. She assumes that every session of the agent is confined to that role, and that the sandbox where a session works uses it too. Both assumptions are wrong.

The role is the `execution_identity` of the `anthropic_beta_bedrock_agent` resource in the Anthropic Terraform provider, which manages Claude Managed Agents agents on Amazon Bedrock. It is the role that a session can take when its create-session request names none. It does not limit the roles of the agent's sessions, because a create-session request can name another role. It is also not the execution role of the session's sandbox. Her review should treat `execution_identity` as a fallback for sessions rather than a ceiling on them.